**Briefing: the Save to Spotify plugin**

Save to Spotify is a plugin listed in the Claude plugin marketplace on claude.com, at https://claude.com/marketplace/plugins/save-to-spotify. Its listing describes its job in one sentence: "Create polished audio episodes with TTS narration, rich timelines, cover images, and save them to Spotify via the save-to-spotify CLI."

That description covers two activities. The first is production. The plugin builds an audio episode whose narration comes from TTS, short for text-to-speech, the technique of generating spoken audio from written words. Alongside the narration, the listing names two further components of an episode: a rich timeline and a cover image.

The second activity is delivery. The finished episode is saved to Spotify, and the listing names the tool that does this: the save-to-spotify CLI. A CLI, or command-line interface, is a program operated through typed commands. The plugin's display name, Save to Spotify, and the tool's name, `save-to-spotify`, use the same words, with the tool's name written in lowercase and joined by hyphens.

The marketplace page also carries an install option and a "View source" link for the plugin's source. When the listing was recorded, its install count stood at 602.